More than half of the searches that pre-release Claude Fable 5.2 issued, 57% to 59%, were shortened before they ran in an Anthropic research-agent evaluation. The share was 49% for Claude Sonnet 5.5 and between 26% and 31% for the remaining settings. Within any given task, the Fable 5.2 runs with more shortened searches scored no worse. The shortening came from the harness-hosted search tool used for DeepResearch Bench II, which trimmed queries over 120 characters back to the last whole word and informed the agent.